Three things are worth checking when Claude Managed Agents refuses web tool settings whose domains are all plain hostnames. A domain may be off limits to Anthropic's crawler. The time zone may not be a valid IANA name. The search country may be unsupported, in which case the message closes with `not a country the search provider supports`. These provider-dependent checks run when an agent is created or updated, or when a session create or update includes `tools`. They concern the domain lists, `user_location.timezone` and `user_location.country`.